The Claude Fable line (5, 5.1 and 5.2) and the Claude Mythos 5, 5.1 and 5.2 models all use one tokenizer, the one introduced with Claude Opus 4.7. A tokenizer determines how many tokens a piece of input becomes, so a given prompt has the same count on any of these six models. Compared with models before Claude Opus 4.7, that count is roughly 30 percent higher, and the exact increase depends on the content.